**Q: Can I wait for the JSON-RPC response to `events/stream` as my signal that an MCP event stream closed?**

No. The MCP Events extension (SEP-3415, created 2026-10-05) says clients MUST NOT depend on receiving it. That response, `StreamEventsResult`, is an empty result with only `resultType` and the subscription ID in `_meta`, mirroring the core `SubscriptionsListenResult`:

```json
{"jsonrpc":"2.0","id":1,"result":{"resultType":"complete","_meta":{"io.modelcontextprotocol/subscriptionId":1}}}
```

It exists to satisfy JSON-RPC's rule that every request gets a response; the meaningful content is in the notifications before it. On Streamable HTTP it arrives only when the server initiates the close, as the last SSE `data:` frame. On stdio, sending it is at the server's discretion.